**When a proxy cuts off compressed model responses**

Some proxies cut off model responses that arrive compressed. Claude Code users behind such a proxy can request uncompressed responses from version 2.1.331 onward. According to the changelog for that release, this isn't yet advised for two cases, self-hosted runners and Remote Control. The environment variable that makes the request is `CLAUDE_CODE_DISABLE_RESPONSE_COMPRESSION`.